MCP Memory, a plugin from Mnemoverse in the Claude marketplace, is a memory service for AI agents. Mnemoverse describes it as "Hosted persistent memory for AI agents that learns which facts help and lets the rest fade". By the developer's account, then, the memory is hosted, it persists, and it treats helpful facts differently from the others, which are allowed to fade.